To manage what you're subscribed to and how you're billed for Claude Models on Google Cloud (Anthropic managed), work on the Google Cloud side. Anthropic operates the Claude API in this offering, but Google Cloud is responsible for access and billing. Both the subscription and its billing are administered in Google Cloud Marketplace, which opens at https://console.cloud.google.com/marketplace and also hosts the listing through which the offering is purchased.